**I'm poking through the Claude for Financial Advisors repo and found a file about "fund health." What does it cover, and does it only apply to one particular data call?**

The file is `partials/rules/fund-health.md` in the GitHub repository anthropics/claude-for-financial-advisors, Anthropic's plugin of advisor workflows for Claude Cowork. It governs fund-health content that a connected third-party platform returns about a portfolio's holdings, meaning two things: the platform's health flags on the funds held, and the fund ideas that appear beside those flags.

It is not limited to one call. The rules hold whichever read returns the content. That includes the platform's own fund-health read, and also a further read such as concentration and flagged issues.